The pre-flight check of the canva-creator skill, in Anthropic's small-business plugin, runs before Stage 1 (the posting calendar) and confirms five items: the brief, the Canva tier, the HubSpot tier, brand assets and a generation budget. The brief item is met when the user has referenced or pasted an approved brief. Otherwise the skill has Claude say: "I'll need the content brief before I can build the campaign. Do you have one from the content-strategy skill, or would you like to write one now?"